A support analyst's dashboard shows a green light beside a connector because its request reads `approved`, but employees say that the connector is gone.

The dashboard reads the wrong field. In the Claude Admin API's Connectors API, the `status` of a Connector Request, the object that Approve Connector Request returns, reports the members' requests and not whether the connector is enabled now. It is `pending` while any member is waiting for a decision. Otherwise it shows the most recent decision, `approved` or `denied`, whether that decision was made through the API or in claude.ai.

For the green light, the analyst can look at `connector_id`, which is null while the organization has no Connector for the listing, including after removing one. The Connectors API is in beta, for Claude Enterprise organizations only, and excludes Claude Platform (Claude Console) organizations and those with HIPAA readiness enabled.